The eval score of a Claude-powered gardening advice bot dropped in the second round of tuning. The developer needs to know what was edited in that round, why, and what the bot then said.

In the `/claude-api hillclimb` workflow, where each round changes the app and reruns a fixed eval, every round gets its own folder in the working directory: `v1/`, `v2/` and so on. Each has this shape:

```
v2/
  change.md
  change.patch
  results.jsonl  summary.json  traces/<id>_rep<k>.json
```

`change.md` says what changed this round and why, as given by the analyzer that proposed it. `change.patch` is the actual diff applied to the codebase. The remaining files are that round's per-case results, its summary header and its full transcripts, one per repeated run. She opens `v2/change.patch` for the edit and `v2/traces/` for the bot's answers.